A developer at a nonprofit tries to recover a long grant paragraph that Claude passed to a connector during a Cowork task. The log shows the start of the paragraph and then cuts off.

She is reading `tool_input` on the `tool_result` event from Cowork's OpenTelemetry monitoring, which Team and Enterprise plans offer. The attribute holds the tool's arguments serialized as JSON and applies to all tools, including MCP tools such as connectors. It has two limits: individual strings over 512 characters are truncated, and the entire string is limited to about 4K characters. A paragraph longer than 512 characters is therefore shortened, so the attribute can't serve as a full copy of long arguments.

Whether events include tool inputs at all depends on the organization's content capture settings, configured in **Organization settings > Data and privacy**.